**Q: I'm reading a feature risk assessment from Anthropic's product-legal plugin, and every citation has a bracketed label after it. What do those labels mean?**

They show where each citation came from. The feature-risk-assessment skill in the claude-for-legal repository tells Claude to tag every citation in the Regulatory landscape and Precedent sections by its origin:

- `[Westlaw]`, `[CourtListener]`, `[regulator site]` or the MCP tool name marks a citation retrieved from a legal research connector.
- `[web search — verify]` marks a citation found through web search.
- `[model knowledge — verify]` marks a citation recalled from training data.
- `[user provided]` marks a citation supplied by the feature team.

Two of these labels contain the word `verify`, and the skill says citations carrying it have higher fabrication risk.